**Can I build my MCP server's caching straight from SEP-2549?**

*I found SEP-2549 marked "Final". Does that make it the authoritative rulebook for list caching?*

Not quite. SEP-2549, "TTL for List Results", is a Standards Track proposal for the Model Context Protocol (MCP). Caitie McCaffrey wrote it, it was created on 2026-04-09, and it reached Final status. Final means the document is now kept as a historical record of the design as it was accepted. Anything that changed in the protocol after finalization won't show up in it. Read the SEP to understand the accepted design for time-to-live (TTL) caching, but take your binding requirements from the current MCP specification and its changelog, which are authoritative.